**Managing MCP servers in Claude Code 2.1.335**

Claude Code, Anthropic's agentic coding tool, works with MCP servers that are either remote or local. Version 2.1.335 changed how they are added, restricted and switched on or off.

For remote servers, the release introduced a new flag:

```bash
claude mcp add --web
```

This command adds a remote MCP server as a claude.ai connector, and the work is done from the terminal. It is available on paid plans.

Local servers came under a firmer rule. In an organization managed in Anthropic's Enterprise Admin Console, Claude Code now stops local MCP servers when the "Allow local MCP servers" option is off. The one exception is a server that an admin's allowlist names.

The commands for toggling servers also behave differently. Typing `/mcp enable` or `/mcp disable` in the terminal without a server name now opens the MCP screen. A user who wants to change every server at once types `all`:

```
/mcp enable all
/mcp disable all
```

Entering these commands got easier in the same release, because Tab now completes the arguments of `/mcp`. The other commands that gained argument completion are `/model`, `/effort`, `/advisor`, `/tui` and `/color`. One rule governs the Enter key in all six, and in the `/plugin` and `/config` menus as well: Enter runs what was typed, unless the user has moved to a row with the arrow keys.